**Q: We already removed a designer from our Claude Enterprise org, and now we're about to have the account deleted entirely. Did we miss our chance to save a copy of her work by removing her first?**

You haven't missed it. An organization data export on a Claude Team or Enterprise plan still includes the data of users who have been removed. Run the export from the Primary Owner's account, and do it before asking Anthropic Support to delete her account, since deletion is permanent.

The export has gaps to plan around. It doesn't yet include the new version of projects (beta). Her artifacts are listed as links instead of copies; private ones may not open for you, and the links stop working once the account is deleted.